The `:master` suffix, one of two optional endings on a Zoom granular OAuth scope alongside `:admin`, appears just twice among Zoom Workspaces endpoints in the Zoom plugin's granular-scopes reference, held in Anthropic's knowledge-work-plugins repository. `workspace:read:reservation:master` is an alternative to `workspace:read:reservation:admin` for List workspace reservation questionnaires. `workspace:update:setting:master` is an alternative to `workspace:update:setting:admin` for Update workspace settings.